**Decision guide: search Fiverr directly or brief Mira?**

Fiverr's MCP, which can be added to Claude from the Claude marketplace, offers a direct search for freelancers and also a matching service run by Mira, Fiverr's AI headhunter. Three questions help in choosing between them.

**Can the need be stated as a skill or a project type?** If it can, direct search fits, because Fiverr's MCP searches freelancers by either one. The user can then look at ratings, read reviews, and go through each freelancer's gigs and pricing before making a commitment.

**Is the project more complex or ambiguous?** Fiverr's listing points such projects to Mira. The user gives Mira a brief, and she matches it with suitable freelancers or with teams.

**Is a Fiverr account at hand?** Browsing, evaluating freelancers and talking to Mira are open to everyone. Submitting a brief through Mira is the step that may call for signing in to a Fiverr account. A user without an account can therefore still compare candidates and talk to Mira.

The MCP lists seven tools. Grouped by their names, five relate to searching and evaluating, and two relate to Mira.

| Route | Tools |
|---|---|
| Search and evaluate | `find_freelancers`, `get_seller_profile`, `get_seller_reviews_summary`, `list_seller_gigs`, `list_seller_reviews` |
| Work with Mira | `talk_to_mira`, `take_brief_to_mira` |